Sending `user.interrupt` is the dependable way to stop scripts in a Claude Managed Agents session with async tools (beta, header `managed-agents-2026-04-01`). On each thread that the event reaches, every open script ends and the open calls close. The narrower alternative is a `user.message` asking the agent to end a single script. That request affects only part of the primary thread's work, but the agent might not carry it out, so a script that must end calls for the interrupt.